# Troubleshooting SSH hosts in Claude Desktop on third-party (3P)

These entries cover SSH remote sessions (Claude Desktop 1.40609.0 or later), where Claude Code runs on a remote host and the managed key `sshHostAllowlist` names the permitted hosts.

**No SSH host appears after a configuration change.** Confirm that the device has the new configuration, then quit and reopen Claude Desktop. In Code, the environment picker lets you select an SSH host or add one by address, port and identity file.

**A host that looks allowed is refused.** Check the name being matched. Claude Desktop uses the `HostName` from the device's `~/.ssh/config`, so an alias in the allowlist won't match a different resolved name. The typed host is used only when that file has no entry for it or can't be evaluated. Check jump hosts too, since each must match an entry. Capitalization, a `user@` prefix and the port are not the cause: matching ignores the first two, and entries don't restrict ports. Valid entries are exact hostnames, IP addresses and `*.` wildcards, and `*.dev.example.com` covers `dev.example.com` plus subdomains at any depth.

**The host can't reach the model endpoint, though the device can.** The host needs a route of its own to the inference endpoint and has to trust its certificate. The remote engine receives the endpoint address from Claude Desktop, but not the device's proxy settings or CA certificates, nor the `AWS_*` and `GOOGLE_*` variables in the user's shell. If the gateway is at `localhost` on the device, remote sessions refuse it.

**A user reaches an unlisted host from a terminal.** This is expected. The allowlist applies to Claude Desktop's connections only, and network controls are the way to enforce a hard boundary.